To save time, a screenwriter's technical partner proposes running the outline agent, the scene agent and the dialogue agent all at once. But scenes depend on the outline, and dialogue depends on the scenes. Anthropic's "Building Effective AI Agents" guide advises against parallel workflows, where multiple agents run simultaneously, in this situation. It says to avoid them when agents need to build on each other's work or require cumulative context in a specific sequence. It also says to avoid them when the task requires a specific order of operations, or deterministic results from running in a defined sequence. A third warning concerns resources: constraints such as model quotas can make parallel processing inefficient. The script agents meet the first two conditions, so by the guide's advice they should not run simultaneously.